**Q: One of our business units uses Claude on Vertex and another uses it on Foundry. Both write C#. Does a single platform client serve both, or do they need different things?**

They need different classes from different packages. The Anthropic C# SDK has a dedicated client for each platform:

- The Vertex team uses `AnthropicVertexClient`, from the namespace `Anthropic.Vertex`.
- The Foundry team uses `AnthropicFoundryClient`, from the namespace `Anthropic.Foundry`.

Each client is installed as its own NuGet package, so the Vertex project adds the Vertex package and the Foundry project adds the Foundry one. A shared library that references both clients would take both packages and both imports:

```csharp
using Anthropic.Vertex;
using Anthropic.Foundry;
```